**Q: How does the TRES Finance plugin fix transactions that have no fiat price, and where do the replacement prices come from?**

The tres-cost-basis skill in the TRES Finance plugin for Claude Code handles missing fiat values in two parts: first it has Claude look up historical prices, and then it has Claude apply them. The lookup runs through the TRES MCP pricing queries, `getStatelessPricing` for a single asset and `getBatchStatelessPricingByAssetClass` for several. According to the skill, these queries use the platform's pricing engine, which aggregates from CoinGecko, CoinMarketCap, exchanges and other sources. The apply step is a bulk fiat edit, run once you confirm the prices.